An approval screen for Claude Managed Agents (beta) can tell reviewers whether a paused tool call is routine or one that the server could not settle. Both kinds arrive with `evaluated_permission` set to `"ask"`. A routine pause, caused by a policy that holds every call for approval, is marked by `evaluation` equal to `{"type": "always_ask"}`. A pause caused by the server failing to reach a determination under the `auto` policy is marked by `evaluation` equal to `{"type": "auto", "evaluated_permission": {"type": "ask", "reason_code": "indeterminate"}}`.